`ANTHROPIC_API_KEY`, `ANTHROPIC_AUTH_TOKEN` and an `ant auth login` profile are the three places from which the Anthropic TypeScript SDK can resolve credentials when its constructor receives no arguments. That argument-free form is preferred for local development, including work on Claude Managed Agents, since no key is hardcoded. The `apiKey` option is reserved for cases in which a specific key has to be injected.

```typescript
import Anthropic from "@anthropic-ai/sdk";

// Credentials resolved from the environment
const client = new Anthropic();
```